`client.beta.messages.tool_runner` builds the beta tool runner in the Claude Ruby SDK from a model, a token limit, tool instances and the opening messages. The returned object can be stepped by hand with `next_message`.

```ruby
client = Anthropic::Client.new
runner = client.beta.messages.tool_runner(
  model: Anthropic::Model::CLAUDE_OPUS_5_6,
  max_tokens: 1024,
  tools: [SearchDocuments.new],
  messages: [{role: "user", content: "Search for information about the climate of San Francisco"}]
)

loop do
  message = runner.next_message
  break unless message
  puts message.content
  break if message.stop_reason != :tool_use
end
```

`SearchDocuments` is the application's own tool class. The loop has two exits: one when no message comes back, and another when the stop reason is anything other than `:tool_use`.